A water utility's IT lead needs a runbook for moving a prompt-screening server for Claude into a two-week observation period and then back to real blocking.

Inference hooks, available to Claude Enterprise organizations and configured by an Owner or Primary owner, handle this with shadow mode, where the AI security server returns verdicts and a deny blocks nothing. On the Inference hooks settings page, the steps are:

1. Under **Failure handling**, set **Mode** to **Shadow mode**.
2. Turn on **Enforce verdicts**, since prompts flow to the server only while it is on. Allow about a minute for that change to reach every Anthropic server.
3. Confirm that the page shows the **Shadow mode — not blocking** badge.

To finish the observation period, set **Mode** back to **Allow the request** or **Block the request**. With enforcement on, verdicts are then enforced again.